A price-monitoring startup has Claude browse competitors' product pages. To avoid reprocessing the browsing tools' definitions on each step, an engineer tried tucking the caching setting into the configuration of one individual member tool. That location isn't accepted.

In the Claude API, prompt caching uses `cache_control` to set a breakpoint, the point where the cached prefix ends. For the browser use toolset, and equally for the computer use toolset, `"cache_control": {"type": "ephemeral"}` belongs on the toolset entry itself. The breakpoint then falls right after the toolset's definition.

A member's `configs` entry cannot hold the marker. The members of these toolsets load together as one definition, so the breakpoint is set for the toolset as a whole. The engineer's fix is to move the field out of `configs` and up to the toolset entry.